**Why the old CA goes last when a Claude Enterprise MCP tunnel changes CAs**

An MCP tunnel install in Claude Enterprise stores a certificate authority (CA) and a server certificate that its proxy serves. The tunnel's page in claude.ai, which an Owner (Owner or Primary Owner) opens from **Organization settings > Tunnels**, lists CAs under **Certificates**. Setup keeps a CA that it finds in storage. A new entry under **Certificates** after setup ran on a previously working install therefore means that the stored CA was lost, and the remedy is to move the install onto the CA that setup added.

The move has a fixed sequence:

1. Serve the new certificate.
2. Check the new CA, first by fingerprint and then with a tool call through the tunnel.
3. Revoke the old CA and the setup token.

Revocation comes third because it takes effect at once. Any install that still uses a revoked CA fails its requests immediately, and keeps failing until an Owner adds the CA again or you replace it.

Step 1 opens with a test of its own: `openssl verify` must show that the stored CA signed the stored server certificate. `OK` lets you go on, and any other output means that you stop and revoke nothing.

Step 3 waits for a passing tool call test. You then follow the procedure for revoking an unused certificate: list the CA that each install of the tunnel uses, stopped installs included, and have an Owner compare that list with the unrevoked entries under **Certificates**. The old CA is the entry that your list lacks.

For a research preview tunnel (a **Beta** badge or **Beta token** on its page, or no **Connect tokens** section), this sequence applies only on release 3.0.0 or later.